An insurance brokerage has a claims-question bot, and its manager wants declined questions answered by a backup model before customers notice. The backlog has one ticket for the bot, which uses the Python SDK and the Messages API, and another for an agent built on Managed Agents.

Only the first ticket fits client-side fallback. This feature is SDK middleware that resends a refused request to the next model in a list. It is in beta on every platform that offers it, supports select models such as Claude Opus 5.5, and works only on the Messages API, through the SDK's beta Messages methods. Managed Agents doesn't have it, so the agent's refused turns need separate handling.

```python
from anthropic import Anthropic, BetaRefusalFallbackMiddleware

client = Anthropic(
    middleware=[BetaRefusalFallbackMiddleware([{"model": "claude-opus-4-8"}])],
)
response = client.beta.messages.create(
    model="claude-opus-5-5",
    max_tokens=1024,
    messages=[{"role": "user", "content": "Is hail damage covered?"}],
)
```